# Recipe: summarize a marketplace validation report in Python

This function turns the JSON report from the Plugins API's `validate_repository` or `validate_archive` endpoint (Claude Enterprise only) into lines for a team channel. It takes the parsed report as a dictionary.

```python
TRANSIENT = {
    "marketplace_host_rate_limited",
    "marketplace_host_server_error",
    "marketplace_host_timeout",
    "marketplace_host_unreachable",
    "marketplace_repo_access_denied",
    "marketplace_sync_transient_fetch_budget_exhausted",
    "marketplace_validate_network_error",
    "marketplace_validate_deadline_exceeded",  # usually transient
}

def hint(code):
    return " (might pass later)" if code in TRANSIENT else ""

def summarize(report):
    code = report["manifest_error_code"]
    if code:
        yield f"NOT VALIDATED {code}{hint(code)}: {report['manifest_error']}"
    for p in report["plugin_errors"]:
        code = p["error_code"]
        yield f"WOULD SKIP {p['name']} {code}{hint(code)}: {p['error']}"
    for p in report["plugin_warnings"]:
        for w in p["warnings"]:
            yield f"WARNING {p['name']} {w['error_code']}: {w['message']}"
    if report["valid"]:
        yield "No errors found; content scan not run"
```

The labels depend on where a code sits, so codes added later need no change. An unknown `manifest_error_code` still means the content could not be validated, an unknown code in `plugin_errors` still means a skipped plugin, and an unknown code on a warning means validation found no reason to skip.

The `TRANSIENT` set holds the eight codes for which the same request might succeed later. The deadline code is transient in most cases only.

Printing `error` next to `error_code` matters because a plugin with several problems carries only the first problem's code, while `error` joins all their messages.

The last line avoids the word "safe". Validation performs just the content checks that a synchronization starts with and runs no content scan, so files the scan cannot check raise no error, and a plugin without errors can still fail or be skipped when the marketplace synchronizes.